**Decision guide: which file, and how many, to ask Claude Skills for**

Claude's Excel, PowerPoint and PDF Skills can each deliver financial reporting. The recommendations below come from the Claude Cookbook notebook "Claude Skills for financial applications" (October 15, 2025), whose authors based their Excel advice on their own testing. The notebook runs `claude-sonnet-5-5` through the beta Messages endpoint of the Anthropic Python SDK, version 2.0.0 or later.

**The audience is a board or a group of investors.** Choose the PowerPoint Skill (`pptx`). It generates professional multi-slide presentations with charts and formatted text, which suits board meetings and investor updates.

**The content is complex and the deliverable is a deck or a PDF.** The notebook rates PowerPoint and PDF generation as very reliable for complex content.

**The deliverable is a small spreadsheet.** Request one workbook from the Excel Skill (`xlsx`) and keep it to 2-3 sheets. That size works reliably and generates quickly.

**The deliverable is a complex Excel dashboard.** Create several focused files instead of one complex file. A company dashboard could become three workbooks:

- `financial_pnl.xlsx` for profit and loss
- `balance_sheet.xlsx` for the balance sheet
- `kpi_dashboard.xlsx` for key performance indicators

**The files are built up in stages.** Use the pipeline pattern, which means creating and enhancing files sequentially.

**Readers still need everything in one workbook.** Generate the focused files first, then combine them programmatically with the Python libraries pandas or openpyxl. This step is only for cases where it is needed.